**Cumulative spend**

Cumulative spend is the running cost of an eval hill-climbing loop on a Claude-powered app. It has two components: the usage recomputed from the `results.jsonl` files, and the billed usage on any failed attempts recorded in `errors.jsonl`. When cost is a guardrail for the loop, the total is recomputed and checked against the budget ceiling, set during planning, in every round.